Someone who needs a design, a slide deck, or a written document can request it from Claude in whatever conversation is open, and the Artifacts tab offers a second starting point. The result can be revised by working with Claude or by editing it directly. Anthropic announced this capability as a beta on September 16, 2026, in the Claude changelog entry "Ask for designs, decks, and docs in any conversation."